**One added line, from 7.66 to 8.7**

Adding "Answer the question with ample detail" raised a prompt's evaluation score from 7.66 to 8.7 in a worked example. The original Python template contained only "Please answer the user's question:" and the `{question}` placeholder; the revised one looks like this:

```python
prompt = f"""
Please answer the user's question:

{question}

Answer the question with ample detail
"""
```

That gain counts as objective evidence that the extra instruction helped. The two templates are prompt v1 and prompt v2 of the prompt eval example in the Claude Academy course "Claude with Google Cloud's Vertex AI".